**My proxy kills the connection while Claude is thinking. Is the API sending nothing?**

*We stream from the Claude API through a proxy that gives up if no text appears for a while. Long reasoning trips it.*

The API is sending data, but the events have no text in them. During thinking, the Claude API holds the stream open with events such as empty `thinking_delta` events, which are the thinking block's deltas with an empty `thinking` string. A timer that counts only visible text treats this period as silence.

There are two fixes, and they apply to clients as well as proxies. You can reset the timer whenever any event arrives, whether or not it has text. Alternatively, raise the timeout so that it covers the wait.